**`openshell sandbox create --approval-mode auto`**

```
openshell sandbox create --approval-mode auto
```

This NVIDIA OpenShell CLI command is a shorthand. At the moment the sandbox is created, it writes the sandbox-scoped `proposal_approval_mode` setting, which is the opt-in switch for auto-approving policy proposals. The value lives at sandbox scope, so a gateway-scoped `proposal_approval_mode` still wins if one is also set. The OpenShell v0.1.2 policy advisor guide documents the flag.